An AI agent working with a team stays current through the context its teammates share. In Building Effective Human-Agent Teams, a course from Claude Academy, this capability is called shared context, and it belongs to multiplayer agents, which have their own identity and memory and can share context across the team or with other agents.